`mcp-tunnel` is the name that Helm commands use, along with `values.yaml`, in the upgrade steps for a Claude Enterprise MCP tunnel. An install that was given another install name uses that name wherever `mcp-tunnel` appears in a step or command. Docker Compose commands run in the install's deployment directory. Argo CD and `kubectl apply`, including Kustomize, follow the Helm instructions wherever there are none specific to the tool. These rules hold unless an individual step says otherwise.